Two analysts compare screenshots after both fail to continue saved conversations on the same server. One error begins `A resumed session can only use Amazon Bedrock's own address`. The other reads `Resumed sessions need Amazon Bedrock's own address, which isn't set on the host.` They assume that they have two different problems.

It is one resume error in Claude Desktop SSH remote sessions, worded differently by version. Before Claude Desktop 19.9903.0, the message starts with `A resumed session can only use Amazon Bedrock's own address`, so the first analyst has an earlier version. An administrator can apply the matching fix, which concerns the host's launcher or its AWS endpoint variables. The analysts don't have to wait for that, because each can start a new session or resume the saved one in a terminal on the host.